**How to start building an app with the Exotool plugin**

Exotool is a plugin in the Claude plugin marketplace, listed at claude.com/marketplace/plugins/exotool. According to its listing, it lets users build secure, full-stack PWAs (Progressive Web Apps) by describing them. The steps below follow the order that the listing gives.

1. **Connect the connector.** The plugin comes with its own Exotool connector, and connecting it is the first step.
2. **Sign in to Exotool.** Signing in uses an Exotool account. Someone who does not have one yet can sign up on the sign-in page itself.
3. **Describe the app.** A description of the app is the starting input. Claude designs three things for it: the screens, the logic and the stored data. That design work happens in the user's Exotool account.
4. **Let Exotool compile the design.** Exotool takes the screens, logic and stored data that Claude designed and compiles them into two bodies of code, the device-side code and the server-side code.
5. **Check the live preview.** Each time the work is saved, a live preview of the app is updated, so the preview reflects the most recent save.

The account matters twice in this sequence. It is what the user signs in to after connecting the Exotool connector, and it is where Claude designs the parts of the app that Exotool then compiles.